CMEK stands for customer-managed encryption key, and the Claude Admin API handles it across two resources. The external key itself lives at `/v1/organizations/external_keys`, where the Python SDK accessor `client.beta.organization.external_keys` offers `create` and `validate`. The link between key and workspace belongs to the workspaces resource: an update to the workspace carries the key's ID in the `external_key_id` parameter. These accessors are in SDK releases from August 26, 2026 on.

```python
client.beta.organization.workspaces.update("<workspace-id>", external_key_id="ekey_...")
```